"Still waiting for available capacity" has a mild meaning when a Claude Tag session runs on an Anthropic-hosted environment. Either capacity is temporarily busy or the session is taking longer than usual to start. No action is needed, and the session normally starts on its own after a wait. If it never starts, Claude posts a "Session failed to start" message in the Slack thread instead. Self-hosted environments show the same message for a different reason: no runner has claimed the session.